A wedding photographer has interviewed other photographers about a booking tool she wants to create. Along the way she learned that their main complaint differs from the one she expected. Can she start building?

Anthropic's Founder's Playbook offers a test for leaving the Idea stage, the validation phase that precedes building. A founder is ready on answering yes to all three questions:

1. Is the problem real and specific?
2. Does the solution address the actual problem?
3. Is there enough signal to justify building?

The second question is the one that applies to her. The Playbook says the actual problem is the one that the validation process revealed. Sometimes that is the problem the founder originally assumed, but not always. If her tool still targets her first assumption, her answer to question two is no, and two yeses out of three are not enough to move on.